**Short question from a front-end engineer**

*Claude Linked billing button. Label text? Logo rules?*

Label it **Link your Claude organization**. That is the one phrase given for the Linked billing button in Claude Platform OAuth, unlike the sign-in button, which has six phrases to choose from.

For the rules on using the Claude name and logo on this button, read the Linked Billing Beta Terms at https://www.anthropic.com/legal/linked-billing-terms. Those differ from the Linked Identity Terms, which cover the name and logo on the sign-in button. Claude Platform OAuth is a Beta Service, so its endpoints, parameters and behavior can change, and it might not be suitable for production use.